Priya, a data analyst at a logistics company, wants to see why a generated database query joins the tables that it does. She also needs the query alone so that her script can run it. Her workaround is to copy the SQL out of each explanation by hand.

Chain-of-thought prompting, which encourages a model to break a problem into steps, fits both needs when XML tags label the output. The Claude Cookbook guide "Text to SQL with Claude" (published September 23, 2024) ends its prompt with these two instructions:

```
Within <thought_process> tags, explain your thought process for creating the SQL query.
Then, within <sql> tags, provide your output SQL query.
```

The wording asks Claude for the reasoning first and the SQL second. Priya can read the `<thought_process>` block to check the logic, while her code parses the separate `<sql>` block.